**Q: There's an advanced networking option in the Claude Code JetBrains plugin about accepting connections from all interfaces. What does it change, and who needs it?**

**Accept connections from all network interfaces**, under **Settings → Tools → Claude Code [Beta] → Networking (Advanced)**, decides which interface the plugin's `ide` MCP server binds to. Disabled, the server listens only on `127.0.0.1` and other hosts can't reach it. Enabled, its port is reachable from your local network, and session traffic and the auth token travel in cleartext when Claude Code connects over the network.

The option exists for cases where the Claude Code CLI can't reach the IDE over loopback, such as WSL2 with default NAT networking or a remote-IDE setup. It is on by default on Windows.